Getting grades 3–5 students to state a crosscutting concept (CCC) themselves, instead of letting it stay implied, takes two teacher actions: posting the concept that is relevant to the lesson, and requiring its use when students discuss and when they write. Explicit naming by students is listed among the non-negotiables for that grade band in `references/science.md`, the file that the `k12-lesson-plan-creation` skill in Anthropic's k12-teacher-skills repository loads for science lessons.